The Claude marketplace listing for Interactive Brokers (IBKR), the integration that connects an IBKR account to Claude, carries a disclaimer about trading symbols. It reads: "Any trading symbols displayed or discussed are for illustrative purposes only and are not intended to portray recommendations." The description then closes with the note "Member SIPC."